# Decision guide: generate an agent, edit it by hand, or both

This guide follows the AI-Assisted Agent Generation Template from the plugin-dev plugin's agent-development skill in anthropics/claude-plugins-official. The template covers having Claude generate an agent configuration that a developer then saves as a Markdown agent file.

**Should you begin with generation?** The template recommends it: "Start with generation, then refine manually for best results." It claims four advantages for AI-assisted generation:

- Comprehensive: Claude includes edge cases and quality checks.
- Consistent: the result follows proven patterns.
- Fast: seconds versus manual writing.
- Complete: a full system prompt structure is provided.

**Does the generated agent need manual edits?** Edit it if any of these five conditions applies:

- It needs very specific project patterns.
- It requires custom tool combinations.
- You want a unique persona or style.
- It is being integrated with existing agents.
- It needs precise triggering conditions.

**Can validation be skipped?** No. The template says to always validate generated agents. Check the file's structure with the script below, then check that triggering works by trying realistic invocation phrasings.

```bash
./scripts/validate-agent.sh agents/your-agent.md
```

**What if the agent falls short?** Identify what is missing or wrong, edit the agent file manually, re-validate it and test again. The template points the editing at four areas. One is better-named trigger scenarios, both in the `description:` frontmatter field and in the "When to invoke" section of the agent body. The other three are a more specific system prompt, clearer process steps and a better definition of the output format.